A Bundle credential in Claude Tag is a secret that a Bundle holds for an outside service. When a session sends a request to that service, Claude Tag adds the credential to the request. The session itself is not given the secret. In the beta Claude API, this object is `BetaClaudeTagBundleCredential`, and its `type` field is `"bundle_credential"`.